**I have full cluster access. Can I remove our Claude Enterprise MCP tunnel entirely from the command line, without involving anyone else?**

No, the command line covers only half of the job. Removing the connectors and archiving the tunnel both happen in claude.ai, and they need an Owner (either the Owner or the Primary Owner role). Your half as the operator is running the commands that stop the tunnel stack and delete its credentials, and you repeat them on every install of the stack.

Nothing goes away in the meantime. The stack continues to run until the tunnel is removed, and the tunnel's tokens and certificate authority (CA) stay on your cluster or host. Agree on the decision with the Owner beforehand, because removal is permanent.